**What a self-hosted Claude Managed Agents server does when you configure nothing**

An operator who leaves the model, pricing and console settings alone still gets defined behavior from a self-hosted Claude Managed Agents server.

| Setting | Behavior when unset | Environment variable |
| --- | --- | --- |
| `pricing.models` | Anthropic's list prices as of the server's release | None |
| `pricing.session_runtime_per_hour` | `"0"` US dollars per hour that a session runs | `CMA_PRICING__SESSION_RUNTIME_PER_HOUR` |
| `compaction.triggers` | Compacts at about 90% of each model's context window | None |
| `models.settings` | No changes to the built-in model catalog | None |
| `console.serve` | `true`, so the server serves its console | `CMA_CONSOLE__SERVE` |

The three rows without a variable share a shape: `pricing.models`, `compaction.triggers` and `models.settings` are each keyed by model ID, and each can be written only in the YAML settings file.

The two pricing rows are what the server uses to compute a session's cost for session budgets. A `pricing.models` entry holds `input` and `output` prices in US dollars per million tokens. Writing an entry for one model doesn't disturb the rest, because every model left out stays at its default price. Prices in the file need quotes, so three dollars is written `"3"`.

Compaction is the step in which a turn compacts its history once the context reaches a given size. To move that point for one model, give `compaction.triggers` a token count under the model's ID. The count can't be below `50000`, and every model listed there must support compaction.